To find out whether a Zoom Video SDK app's token endpoint is responding, request its `/api/signature` path; the reply should be JSON.

```bash
curl -sS -i "$VIDEO_SDK_BASE_URL/api/signature"
```

Reachability of the app page is tested by requesting the base URL alone, which should return HTML.

```bash
curl -sS -i "$VIDEO_SDK_BASE_URL"
```

These `curl` checks are the validation commands in the Video SDK 5-Minute Preflight Runbook, which is part of the partner-built Zoom plugin in Anthropic's `knowledge-work-plugins` repository.